**Q:** I jot notes to myself as comments on my decks in Claude Desktop on third-party (3P). As long as I don't tag `@claude`, Claude never sees them, correct?

**A:** That holds only before Claude Desktop 19.56994.0. In those versions, Claude sees only the comment threads sent to it, which you do with **Send to Claude** or `@claude`.

In 19.56994.0 or later, when Claude reads the comments on a design or a deck, it also sees the comments that you didn't send to it. On these versions, your untagged notes are visible to Claude whenever it reads that deck's comments.